**Q: I'm new to the Anthropic Terraform provider. I assume the pre-raise amount under `auto_raise.reverts_to` on a spend limit is a plain number in dollars?**

No, it is a string, and it is in the minor unit of the currency. On the `anthropic_beta_spend_limit` resource, the `amount` variant of `auto_raise.reverts_to` contains one read-only String attribute, also named `amount`. It holds the per-user limit the member had before the automatic raise, written as a non-negative integer decimal string in the minor unit of the limit's `currency`. The `currency` attribute is the ISO 4217 code of the organization's billing currency. For USD the minor unit is cents, as with the resource's top-level `amount`, where "50000" is $500.00. Automatic raises occur only on a Claude Enterprise member's per-user limit.